# Pull request review: "Add a quick-answers toggle" for a Claude API chat

**What the change does.** When a user flips the toggle partway through a chat, the application rewrites earlier turns to add an instruction for brief replies, and it tries to lower effort for the following replies.

**Comment 1, blocking: rewriting history.** Edits to earlier turns can fall under the prefix checks of preserved thinking. Which edits get checked, and on which models, is spelled out at `https://platform.claude.com/docs/en/build-with-claude/preserved-thinking/prefix-checks.md`. That page also says what a failed check does on each model and how to handle both outcomes. This change handles neither outcome.

**Comment 2, suggestion: append the instruction.** The Claude API lets you add a system message in the middle of a conversation, on the models that accept one. Please confirm that ours does. If the instruction should cover a single turn, look at turn-scoped messages, which have a beta header of their own. `https://platform.claude.com/docs/en/build-with-claude/mid-conversation-system-messages.md` explains both kinds and their effect on the prompt cache, which this chat uses.

**Comment 3, blocking: the effort change.** For per-message effort, the request needs two parts, a system message and a beta header. Check these points against `https://platform.claude.com/docs/en/build-with-claude/effort-per-message.md` and note the answers in the description:

- where the message must go
- when the change takes effect and how long it holds, since the user can flip the toggle back
- the errors and restrictions
- whether our platform and model support it